Reviewing a colleague's copy of a sample project, Hana has two questions: which file handles the browser sign-in, and where do the scripts keep the code they have in common? The project is the Sentry triage quickstart for Claude Managed Agents, found at `managed-agents/sentry` in anthropics/claude-quickstarts.

The sign-in lives in `oauth_setup.py`. It runs browser OAuth with PKCE, then creates and validates the `mcp_oauth` credential, the vault entry that holds the access and refresh tokens for Sentry's hosted MCP server. Scheduled sessions need this credential because Claude Code does not share the OAuth session of its Sentry plugin.

The common code lives in `managed_agents.py`. It holds the shared client, the loading of env and `sentry-config.json`, the lookup of resource IDs in `claude-lock.json`, and event streaming. Hana reads the first file for authorization and the second for the plumbing.